Using Claude for a long time does not make a person better at evaluating its output, and neither does knowing the features well. That finding from Anthropic's AI Fluency Index means the skill of questioning Claude's results needs intentional teaching rather than exposure alone. It also tells trainers where scarce hours should go: toward this evaluation skill first. The research calls the group of behaviors involved in judging what Claude returns Discernment.